Felipe, a freelance developer, leaves his test server running all day while he browses the web in other tabs. The server backs an invoice-preview panel that he tries out locally and in Claude. He would like pages from unrelated websites to be turned away if they send it requests from his browser.

The `originValidation` middleware from `@modelcontextprotocol/express` does this for an MCP App server, the backend of an interactive UI on the Model Context Protocol. In TypeScript with Express:

```typescript
import { originValidation } from "@modelcontextprotocol/express";
import cors from "cors";
import express from "express";

const expressApp = express();
expressApp.use(cors());
expressApp.use(originValidation(["localhost", "claude.ai"]));
expressApp.use(express.json());
```

With the list `["localhost", "claude.ai"]`, the server rejects browser requests from any site other than localhost and claude.ai. Felipe places the line after `cors()` and before `express.json()`, ahead of the `/mcp` route that handles MCP traffic.